Limiting what a hostile Linear issue can reach is left to whoever deploys Anthropic's Linear bridge quickstart for Claude Managed Agents. By default its agent uses `bash` and web fetch under `always_allow`, with open outbound network access and no human approval, which the quickstart compares to executing a stranger's script. The advice is to leave secrets out of the sandbox and to narrow the credentials of any mounted repository or MCP tool. To restrict egress, set networking to `limited` with an allowlist in `environments/linear-assistant.yaml`.